A CTO weighing whether previewing a vendor's unreleased AI model is worth her engineers' late nights wants to know if testers feel heard. Paulo Arruda, a Staff Engineer at Shopify, answered from his own experience in Anthropic's February 9, 2026 article on early access to Claude Opus 4.6, the period when a small group of customers tests a model days before public launch. "We're not just passive testers — we're partners in development," he said. "When we identify issues or patterns, Anthropic listens and iterates." Arruda also named what Shopify gains from taking part: "We get to shape the future of tools our engineering organization will use."